The production `userState` object in the Team Chat samples reference of the Zoom plugin for Claude wraps a database table named `user_state` in two async methods. `get(userId)` selects the rows matching the user. `set(userId, state)` performs an upsert, meaning it inserts a row or, when the `user_id` conflicts with an existing one, updates that row's state.

```javascript
const userState = {
  async get(userId) {
    return await db.query('SELECT * FROM user_state WHERE user_id = $1', [userId]);
  },
  async set(userId, state) {
    return await db.query('INSERT INTO user_state (user_id, state) VALUES ($1, $2) ON CONFLICT (user_id) DO UPDATE SET state = $2', [userId, state]);
  }
};
```